**Q: I'm splitting the Linked billing setup into tickets. What are the deliverables?**

Five items cover the Claude Console setup for Linked billing, the Claude API beta in which customers pay for Claude usage through their own organizations:

- **Client ID:** the app's public identifier, starting with `clid_`.
- **Client authentication:** how your back end proves that requests to `auth.claude.com` come from your app.
- **Operator service account:** the non-human account in your Claude organization that bills linked customers.
- **Default workspace:** where requests that use a customer's own access token run.
- **Refresh token decision:** your choice about whether the app gets refresh tokens.

Whoever takes the tickets needs the Admin role in your Claude organization for each step.